Before approving two days of cleanup, a manager at an online pet-supply shop wants to know what to expect. The order-status assistant has just gone from Claude Sonnet 4.6 to Claude Sonnet 5, and its system prompt still reflects the older model.

The honest forecast is lower cost, not better answers. Anthropic evaluated a prompt audit (removing prompt patterns written for an older model) on this same migration in August 2026, using 44 support tickets with deterministic grading. Going from Claude Sonnet 4.6 to Claude Sonnet 5, the audit took 14% off the cost per ticket at the same accuracy. The accuracy differences between the Sonnet cases were within noise.

The developer should therefore justify the work as a savings project, track cost per ticket on Claude Sonnet 5 before and after the edit, and use accuracy only as a check that nothing slipped.